**From image to kitchen: what Claude can do with one recipe photo**

Vision is Claude's ability to analyze and understand images, including photos, screenshots, diagrams and handwritten notes. When the image is a handwritten recipe, Claude can pull out the text, supply helpful context about ingredients or techniques, and produce a digital card. The conversation can then continue in several directions.

One direction is interactivity. Claude can deliver the recipe as an HTML artifact, an interactive page for digital sharing. A serving size adjuster on the page recalculates ingredient quantities automatically as the number of servings changes. The prompt can also call for a small "Explore the Tradition" box with cultural context about the dish, and for the original handwritten card to be shown at the end in a museum-quality frame.

A second direction is teaching. Claude can explain the reasoning and science behind cooking steps, so that the instructions become a lesson. A cook might ask why the order of adding vegetables to a sofrito base matters, or what happens chemically when rice is browned first.

A third direction is errands. Claude can extract specific pieces from longer content and reorganize them for another purpose, such as turning a recipe into a shopping list sorted by store section. With Claude for iOS, to-do or shopping items can be added directly to an existing list in the Reminders app. A request can also include a reminder to go to the grocery store after work.